Start the `ant` CLI worker for self-hosted Claude Managed Agents from `/srv/agent` without naming a directory, and the agent's tools operate in `/srv/agent`, with tool calls sandboxed to it. That follows from the default value `.` of the `--workdir` flag. The command below therefore behaves as if `--workdir . --max-idle 60s` had been written out, since `60s` is the default for `--max-idle`.

```sh
cd /srv/agent
ant beta:worker poll --environment-id env_...
```

Further flags, `--unrestricted-paths` and `--log-format`, are explained by `ant beta:worker poll --help`.